A `bearer` credential in the Claude Tag API (beta, Claude Enterprise organizations only) adds HTTP headers to Claude's request and replaces any header with the same name. Its `headers` field is a list of objects. Each has a required `name`, such as `Authorization`, and a required, secret `value`. The `value` is the header's whole value including any scheme, as in `Bearer YOUR_TOKEN`, and it can't start or end with a space.